Claude Mythos 5.2 carries a retirement commitment: Anthropic will not retire it sooner than November 9, 2027. That date falls one year after the model's release on November 9, 2026. The commitment names the earliest possible retirement, so it is a floor and not a scheduled shutdown date. The status shown for the model is "Active (verification required)", which reflects that only organizations verified through Anthropic's verification programs can use it.